A graduate student in ecology comes back from a long field season, opens her laptop and finds that the separate desktop program she used for analyzing data with Claude no longer works. She wants her earlier analyses back and needs to know where to run new ones.

The standalone Claude Science desktop app has closed. Claude Science has moved into Claude itself, where users turn it on, so the place for her new analyses is Claude with Claude Science turned on.

Her earlier work has its own route. People who used the Claude Science app before can add their work to Claude at claude.ai/move-claude-science. A migration FAQ covers questions about the move.